Kenji signed up for a paid Claude plan with the email address from his old job at a logistics company. He has since left, the mailbox is closed to him, he can't log in to Claude, and the plan is still tied to his card. The usual refund steps begin with logging in, so they aren't open to him.

For an account that a person can't access, the route is Claude's Support team. Kenji must contact them from another email address, such as his personal one, and put the old work address, the one tied to the inaccessible account, in the cc field. He then writes back to cancel the paid plan and request a refund so that the team can assist. Payments are refundable only under the Consumer Terms of Service, where the law requires it, or in cases of fraud.